**How do I take a service account out of a workspace through the Claude API?**

*I added a service account to one of our workspaces and it doesn't belong there anymore. Which call removes it?*

Use the Delete Service Account Workspace Member endpoint of the Claude API. It removes one service account from one workspace, and both are identified in the URL:

```
DELETE /v1/organizations/workspaces/{workspace_id}/service_accounts/{service_account_id}
```

Send it with an OAuth access token that has the `org:admin` scope, because Admin API keys are rejected here. Two cases behave differently: a service account keeps a membership in the default workspace even after this call, and an archived workspace returns 400.